**Users hit our Stop button and the job flips to "complete"** *Stop sends an interrupt to a Claude Managed Agents (beta) session that uses dynamic workflows. An idle follows, and our completion check accepts it.*

An idle that your own request causes, such as an interrupt, needs separate handling. Ask whether a workflow run has ended since the last idle that counted.

If one has, this idle doesn't count as done, since the agent may not have taken its turn on that run's ending notice. Wait for the next idle. After an interrupt, count only an idle that comes after your next `user.message` or `user.define_outcome`.

If no run ended in that span, treat the idle like any other. The usual test then applies: `stop_reason` `end_turn` with no run open.